**Quick answers for some jobs, careful ones for others**

Samir coordinates events for a conference company that provides Claude Desktop on third-party (3P). He wants fast replies when he rewords an invitation and a much more thorough answer when he untangles a three-day schedule. So far he has been typing "think harder" or "be quick" into his messages.

The **Effort** control in the model picker is made for this choice. An effort level sets how much thinking Claude puts into each response. Higher levels give more thorough answers, but they take longer and use more tokens. Samir can select a lower level for the invitation and a higher one for the schedule. The levels on offer depend on his organization's configuration, because the control doesn't offer levels above a cap that an administrator sets with `maxEffort`.